Refresh tokens are treated differently under pure OAuth and under OpenID Connect (OIDC), and that gap matters for the Model Context Protocol (MCP). The protocol bases its authorization mechanism on OAuth 2.1, yet in practice a large number of deployments run against Authorization Servers that also speak OIDC. The proposal that described this mismatch is SEP-2207, "OIDC-Flavored Refresh Token Guidance," created 2026-02-04 and now Final. Changes to MCP after its finalization appear in the specification and changelog, not in the proposal.